After a weekend hackathon, Wen's account holds several throwaway setups that nobody will use again. She is writing a cleanup script and wants it to log a line only when a removal has actually gone through.

In the beta Environments API of the Claude platform, the Delete Environment endpoint removes one environment, identified by its ID:

```
DELETE /v1/environments/{environment_id}
```

The call returns a confirmation of the deletion, so Wen's script has a response to check before it writes its log line. Because the endpoint works on a single ID, the script sends one `DELETE` request for each environment on her list, putting that environment's ID in place of `{environment_id}` each time.